**Questions and answers: how clinicians took up Elation Health's Clinical Insights**

*What is Clinical Insights for?*
It is a chart summary feature in Elation Health's electronic health record (EHR) for primary care, powered by Claude Haiku 4.5. Elation's CEO and Co-Founder, Kyna Fong, said it targets pre-visit prep and in-visit review, which she called the hardest part of chart review in primary care. Those are the moments, in her words, "when clinicians need instant clarity on what's changed and why it matters."

*How did Claude come to run it?*
Elation tested Claude against real primary care workflows and concrete performance targets for chart intelligence in the EHR. Latency, reasoning quality and safety settled the decision. Claude's handling of complex instructions also stood up well, which is essential when supporting physicians' decisions across large amounts of clinical data.

*Did clinicians adopt it?*
According to Anthropic's customer story, usage doubled after the migration to Claude, and weekly usage by prescribers was trending steadily upwards. Clinical Insights emerged as the fastest-adopted AI feature in Elation's portfolio.

*How does that relate to Elation's other AI tools?*
Elation launched its clinical AI platform in August 2025. Since then, adoption of AI tools across the whole platform has more than tripled among active clinicians. That figure covers the full portfolio, while the doubling applies to Clinical Insights alone.

*What do clinicians say they get from it?*
They report that it helps "cut through the overload of EHR data" with quick summaries of focused condition management, recent visits, abnormal results and even suspected but undocumented conditions. Many write custom prompts that bring clinical events, messages, new results, incomplete care plan items, open care gaps and outside records together in one explainable view.